`@Claude what can you access from this channel?` is a message that works as a verification check for the GitLab connector in Claude Tag. Sent in a channel where GitLab applies, it returns GitLab, confirming that the connector is active there. The connector gives Claude access to the GitLab API through a personal access token, and it can be on everywhere or restricted to some channels, so the message has to be sent in a channel that the connector covers.